Setting up a new intake form is one job that can be done from within Claude through a marketplace plugin. Checking on pending applications is a second, and retrieving a signed document is a third. All three appear as example uses in the Claude marketplace listing for Cognito Forms, the plugin that lets users create forms and manage their data without leaving Claude.